Midway through work on a very large codebase, a contractor sees a notice that he needs extra paid usage for the bigger context window. He turns it on while the session is still open, comes back, and finds nothing has changed.

The notice is Claude Code's "Usage credits required for 1M context" message. Claude Code 2.1.268 improved its wording to explain this exact case: usage credits turned on mid-session take effect after restarting Claude Code.

So the running session does not pick up the credits he just enabled. He exits Claude Code and starts it again, and the credits apply from then on. To get back to the same conversation after the restart, he can launch with the `--continue` flag:

```bash
claude --continue
```